The **Organizations** list on the Claude for Government tenant **Analytics** page (in beta, in the tenant admin portal) has a checkbox for each organization. Clearing an organization's checkbox removes that organization from two places: the figures on the page and the CSV files downloaded from it. After making the selection, the tenant administrator clicks **Apply**, which loads the figures with the chosen settings.